The control software for an aquarium's life-support systems polls sensors on its own schedule, and that polling has to continue between Claude's tool calls. Its maintainers also avoid beta dependencies. They wonder whether the Claude API SDK tool runner, the helper that runs the tool-calling loop automatically, still suits them.

A manual agentic loop fits here, because they want to own the entire loop. The reasons for doing so are:

- a custom transport;
- request shapes the SDK cannot build;
- per-token streaming on an SDK whose runner doesn't support it;
- not wanting the runner's beta dependency;
- control flow that doesn't fit the runner's per-turn hooks, such as interleaving unrelated work mid-loop.

The aquarium meets the last two. Its loop repeats while `stop_reason` is `tool_use` or `pause_turn`, runs tools only at `tool_use`, appends the full `response.content`, and puts the matching `tool_use_id` on each `tool_result`.